**Start session** is the middle step of running an agent in the browser console of a self-hosted Claude Managed Agents server. Before it, create the agent: select **Agents** in the sidebar, click **Create agent**, choose a starting point such as **Blank agent**, enter a name, and click **Create agent** again. On the agent's page, **Start session** lets you select an environment, one that a worker is polling, and click **Create session**. Finally, send a message from the box at the bottom of the session's page.